Code that calls the Claude API can hit 400, 403 or 404 errors because of where it runs, even when its API key is valid. The place in question is a `limited` cloud sandbox in Claude Managed Agents, a sandbox with restricted network access, from which the Claude API refuses certain calls. Affected requests include some vault, memory store and file operations, as well as Messages API requests that redeem a fallback credit. Managed Agents is a beta product, and its beta header is `managed-agents-2026-04-01`.